A request with a prompt smaller than 200k can still be missing from a `0-200k` filter in the Claude API's legacy Messages usage report, `GET /v1/organizations/usage_report/messages`. This happens when its model's own long-context boundary, the one billing also uses, sits below 200k and the prompt exceeds it, so the request is counted under `200k-1M`. Classification depends on prompt size against that per-model boundary, which makes `"0-200k"` and `"200k-1M"` class labels rather than literal ranges in the `context_window` field and the `context_window[]` filter.